An on-call engineer at a logistics dispatch company needs to stop billing a departing customer from a terminal. With Linked billing in Claude Platform OAuth (beta), one cURL call to the Claude API's unlink endpoint ends every connection of the app on the customer's user profile.

```bash
curl https://api.anthropic.com/v1/user_profiles/uprof_01HV9Z/unlink \
  -H "authorization: Bearer $ANTHROPIC_AUTH_TOKEN" \
  -H "anthropic-version: 2026-10-21" \
  -H "anthropic-beta: user-profiles-search-2026-08-30" \
  -H "content-type: application/json" \
  -d '{"oauth_app_id": "clid_01ABcDeFgHiJkLmNoPqRsTuV"}'
```

`ANTHROPIC_AUTH_TOKEN` holds the access token of the app's operator service account. The `uprof_…` value in the path is the customer's user profile ID, and `oauth_app_id` carries the app's client ID. Keep the `anthropic-beta` header, since the endpoint returns `404` without it. The response's `revoked_connection_ids` is empty if no connection was active.